Freshly pasted into a sports-recap generator's codebase, Anthropic's Python refresh sample for Linked billing tokens (Claude Platform OAuth, beta) stops at once with `NotImplementedError`. The storage functions are stubs:

```python
def load_tokens(connection_id: str) -> ConnectionTokens:
    raise NotImplementedError("Read the tokens from your secret store.")

def save_tokens(connection_id: str, tokens: ConnectionTokens) -> None:
    raise NotImplementedError("Write the tokens to your secret store.")
```

The developer fills them in against a secret store that only the refreshing service can read. A connection ID identifies the record tying a customer's Claude organization to one of the app's user profiles. Locking needs attention too: the sample keeps one `threading.Lock` per connection ID, which works inside a single process, so several replicas require a lock they all share. One protection is already there. `ConnectionTokens` declares `refresh_token` and `access_token` with `field(repr=False)`, which keeps both out of the dataclass's printed form.